**How to fetch every managed agent, archived ones included**

One call to List Agents (`GET /v1/agents`, part of the Claude API's Managed Agents beta) returns a single page. A complete export needs a loop and two changes to the defaults.

1. Raise the page size. The `limit` query parameter caps the results per page. It is 20 when omitted and cannot exceed 100, so `limit=100` needs the fewest requests.
2. Ask for archived agents. They are excluded unless `include_archived` is set to true, because that boolean defaults to false.
3. Read `data` from each response. It is the array of `BetaManagedAgentsAgent` objects for that page.
4. Copy `next_page` from the response into the `page` query parameter of the next request. The value is an opaque cursor, so pass it along as received.
5. Finish when `next_page` comes back null, which means that no more results exist.

This shell script uses curl and jq to print each agent's ID and name:

```bash
page=""
while :; do
  args=(--data-urlencode "limit=100" --data-urlencode "include_archived=true")
  [ -n "$page" ] && args+=(--data-urlencode "page=$page")
  resp=$(curl -s -G https://api.anthropic.com/v1/agents "${args[@]}" \
    -H 'anthropic-version: 2026-10-21' \
    -H 'anthropic-beta: managed-agents-2026-04-01' \
    -H "Authorization: Bearer $ANTHROPIC_API_KEY")
  echo "$resp" | jq -r '.data[] | "\(.id) \(.name)"'
  page=$(echo "$resp" | jq -r '.next_page // empty')
  [ -z "$page" ] && break
done
```

The first request sends no `page` value, since a cursor can only come from a previous response. Note that the two names differ: the response field is `next_page`, and the request parameter is `page`.